**Where's the privacy control on anthropic.com? I can't find it.**

Look in the footer of anthropic.com, Anthropic's main website, and click "Terms and policies > Privacy choices". That link lets you control how and when your personal data is shared or used. It is one of three routes Anthropic provides; the other two are "Settings > Help > Your privacy choices" in the overflow menu of claude.ai and global privacy controls enabled in your browser. Necessary cookies, which provide basics such as authentication, site preferences and security, cannot be refused.